**Who puts the files under `inventory/` in our Enterprise Frontier Safeguards bucket?**

Amazon S3 itself delivers those inventory reports. The bucket policy in the Enterprise Frontier Safeguards (EFS) CloudFormation template for a customer-held bucket has an Allow statement, `S3DeliversInventoryReports`, whose principal is the service `s3.amazonaws.com`. It grants a single action, `s3:PutObject`, on `inventory/*` and `safeguards-data/inventory/*`.

Three conditions must all hold:

- `aws:SourceAccount` equals the AWS account that owns the bucket.
- `aws:SourceArn` matches the ARN of this same bucket.
- `s3:x-amz-acl` equals `bucket-owner-full-control`.

A delivery whose source is another bucket or another account doesn't satisfy the statement, and the grant covers no prefix other than those two.